About three paused turns in every hundred was the point where the 5-minute and 1-hour prompt cache durations cost the same on Anthropic's 20-issue triage job. The median was near 3.1% over 45 Claude Sonnet 5.5 sessions, near 3.3% over 45 Claude Sonnet 5 sessions, and 3.1% to 3.2% over the 36 Claude Opus 5.5 sessions at each effort level. Sessions on the 5-issue subset were excluded. Anthropic measured this share in August and September 2026 and calls it the break-even.